Seventeen versus seven is the gap in Available models that think between tool calls on Microsoft Foundry's Messages API, and two versus one is the gap in beta models, which work only with deprecated extended thinking and the beta. The larger figures belong to Microsoft Foundry (hosted on Anthropic) and the smaller to Microsoft Foundry (hosted on Azure). A developer who wants the wider model choice for interleaved thinking finds it in the Anthropic-hosted option.